Two editions back, a board-game publisher's rules explainer described a trading rule that the designers have since scrapped. The developer wants that single outdated edition of the uploaded instructions gone, and has no wish to retire the explainer's instructions as a whole.

On Claude Platform, those instructions are a custom skill used by a Claude Managed Agents agent, and each edition is a version managed through the Skills API. The operation for removing one version is Delete Version:

```
DELETE /v1/skills/{id}/versions/{version}
```

The path needs two values. `{id}` is the skill's ID, such as `skill_abc123`, and `{version}` names the version to remove. If the developer is unsure which version holds the scrapped rule, `GET /v1/skills/{id}/versions` lists the candidates. The shorter path `DELETE /v1/skills/{id}` is a different operation, Delete Skill, which targets the skill itself.